**Anthropic Java SDK 3.0.0**

Version 3.0.0 of the Anthropic Java SDK (`anthropic-sdk-java`) was released on 2026-10-21. It added support for the new API version 2026-10-21, and the release flagged that addition as a breaking change. The same version extended the operation that lists spend limits in two ways: it gained a `workspace_id` filter, and it gained the `usage_tier` scope type.